`headersHelper` for plugin marketplaces arrived in Claude Code 2.1.238. Placed on a url marketplace or on a catalog entry, it runs a command that mints HTTP headers, such as a short-lived token, for catalog fetches and same-origin archive fetches. A catalog entry's `headersHelper` runs only when that plugin is installed or updated, and only after its command is shown. These commands ask `[y/N]` unless `-y` is passed:

```bash
claude plugin install
claude plugin update
```